A QA tester for a library's catalog assistant wants to time what the first visitor experiences, when nothing has been stored for reuse. Her reruns keep reporting cache reads, because earlier tests sent the same long system prompt to the Claude API.

Prompt caching reuses a prefix, the opening part of a request, that was sent before. To test against a cold cache, the Claude Cookbook on latency optimization puts a tag at the very start of the system prompt, ahead of all other content. A tag that nobody has sent before makes a prefix the cache has never seen, so each cold test needs a new tag. The reply's `usage.cache_read_input_tokens` and `usage.cache_creation_input_tokens` give the cache read and write counts for the run. In Python:

```python
def tagged_system(tag, prompt):
    return f"({tag})\n\n{prompt}"
```